"Enterprise Transformation with Claude on AWS: Paths to Production" is an on-demand webinar from Anthropic that presents four ways to run Claude on Amazon Web Services (AWS). They are Claude Platform on AWS, Claude on Amazon Bedrock, Claude Enterprise in AWS Marketplace, and Claude Desktop on Amazon Bedrock. The event is pre-recorded, a rebroadcast of a 16 September session. Its featured speakers are Jamal Arif, Member of Technical Staff at Anthropic, and Ayan Ray, Worldwide Tech Lead for Anthropic Partnership at AWS.